A backend developer named Tomás is building a connector that reads a client's Google search performance data. He has to decide which permissions to request, how to keep one client's access separate from another's, and what happens when someone withdraws access.

The skill built for this is gsc-api-access-and-revocation, one of 12 skills in the GSC (Search Console) Optimizer - Automations.app plugin listed in the Claude marketplace. According to the listing, it reviews five things: Search Console OAuth scopes, property permissions, grant isolation, revocation and authorized read-operation allowlists, meaning lists of the read operations that are permitted. Its stated use is designing or troubleshooting a GSC (Google Search Console) API or MCP connector. Tomás is at the design stage, so he adds the plugin to Claude and uses this skill for the review. It would apply equally if his connector already existed and needed troubleshooting.